A growth investor is weighing a stake in a subscription software company. She needs to know whether customers stay and pay more over time, what the fund could earn under different outcomes, and how to present the case to the partners who decide.

Three skills in the private-equity plugin of Anthropic's Claude for Financial Services line up with those questions:

- unit-economics (`/unit-economics`): annual recurring revenue (ARR) cohorts, lifetime value to customer acquisition cost (LTV/CAC), net retention and revenue quality
- returns-analysis (`/returns`): sensitivity tables for internal rate of return and multiple on invested capital (IRR/MOIC)
- ic-memo (`/ic-memo`): investment committee memo drafting

She triggers each one by typing its slash command. The repository's agents draft work product such as memos for review by a qualified professional, and they do not make investment recommendations.